**Q: Upgrading from Claude Opus 5.5 to Claude Opus 5.6 gave us an error about data retention. Opus 5.5 never complained. Is this a bug?**

It's expected. Claude Opus 5.6 has a data retention requirement that Claude Opus 5.5 lacks. If your organization or workspace uses zero data retention (ZDR) or keeps data for under 30 days, Claude Opus 5.6 returns a 400 reading "In order to access this model, your organization or workspace must have data retention enabled." The exception is an organization that Anthropic has authorized to use this model with ZDR.

If you reach Claude Opus 5.6 through a cloud platform, you may have to turn 30-day retention on there. Claude Sonnet 5.6, like Claude Opus 5.5, carries no retention requirement of this kind.